**Just the `Condition` block, for three workspaces**

*Principal and actions are done. What exactly is the `Condition` part that restricts an Anthropic CMEK key in AWS KMS to chosen workspaces, and where do three IDs go?*

Here is the block, which belongs in the `AllowAnthropicCMEKCrypto` statement of the key policy for Anthropic CMEK (customer-managed encryption keys):

```json
"Condition": {
  "StringEquals": {
    "kms:EncryptionContext:anthropic:org_uuid": ["<ORGANIZATION_UUID>"]
  },
  "StringEqualsIfExists": {
    "kms:EncryptionContext:anthropic:compartment_uuid": ["<COMPARTMENT_UUID>"]
  }
}
```

Your Anthropic organization ID fills the first array. The second array holds one compartment ID, the policy's identifier for a workspace, for each workspace that uses the key, so yours gets three entries. An unlisted workspace can't use the key. A key that already protects data needs one more statement as well.